An interview-driven walkthrough is available to any developer who has a new Managed Agent to set up. Claude Managed Agents is in beta, and it provides stateful agents with Anthropic-hosted tool execution, persistent agent configs, and per-session sandboxes. The walkthrough is the onboarding flow of the open-source `claude-api` Agent Skill, and typing `/claude-api managed-agents-onboard` starts it.